`agentmail-mcp` is a component of the AgentMail plugin in the Claude marketplace. It configures or troubleshoots the hosted AgentMail MCP server for Codex, Claude Code, Cursor, Claude.ai, ChatGPT, or another Streamable HTTP MCP client. The topics it is used for include installation, OAuth and API-key headers. AgentMail is the plugin that gives an agent its own email address.